**Four operations on a Stytch Project's Redirect URLs**

Adding, retrieving, changing and removing Redirect URLs in a Stytch Project each have a dedicated tool that an AI assistant can call. A new entry is added with `createRedirectURL`, and the full set is fetched with `getAllRedirectURLs`. An existing one is changed with `updateRedirectURL` or removed with `deleteRedirectURL`. All four are tools of the Stytch MCP Server, offered through the Claude marketplace's Stytch plugin.